**A timeout reported for a hook that had already finished**

On Claude Code versions earlier than v2.1.305, an orchestrator log could contain `timed out after 60000ms, sending SIGTERM to process tree` even though the hook starting an on-demand runner had exited. The cause was a leftover process that kept the hook's stdout or stderr open. In the **Activity** tab, the failed session carried either the hook's final stderr lines or `spawn-runner hook timed out after 60000ms` as its spawn error. The limit being hit was `--hook-timeout`, applied to the `spawn-runner` hook in self-hosted environments, a public beta for Team and Enterprise plans.